**Q: Our credential covers several workspaces. Which C# SDK release gave us a per-request option for the workspace, and did anything else ship with it?**

Version 12.46.0 of the Anthropic C# SDK, released 2026-09-04, added a `workspace_id` request option for multi-workspace credentials. If you are on 12.45.0 or earlier, upgrade to get it.

Two other API changes arrived in that release. The limit on a Managed Agents vault refresh token was raised to 8192 characters. The SDK also gained named types for the state of organization compliance settings, building on the Admin API support for those settings that version 12.45.0 (2026-09-01) had introduced.